**Anything to set up before running the Managed Agents security check in Claude Code?**

Two things. Update Claude Code, and set up the `ant` CLI for the workspace that the agent belongs to; the CLI quickstart shows how. After that, run the command in Claude Code:

```text
/claude-api managed-agents-secure
```

The command is part of the Claude API skill that ships with Claude Code. It checks an agent on Claude Managed Agents (beta), along with its environments and vaults, against the recommended security settings. It reports what to change without modifying anything.